A grant-writing assistant occasionally files a proposal that ends in the middle of the budget narrative. Both the title and the body are present as strings, so the schema check passes and the tool runs.

The filing tool uses `eager_input_streaming: true`, which makes the Claude API send tool input as it is generated, without buffering. Any stop other than `tool_use` can cut a `tool_use` block off mid-input, and truncated input usually parses as a valid partial object. The response's `stop_reason` is what catches this case, so tools run only when it equals `"tool_use"`:

```python
with client.messages.stream(...) as stream:
    message = stream.get_final_message()

if message.stop_reason == "tool_use":
    ...  # validate the input, then run the tool
```

For the cut-off proposal, a `max_tokens` stop calls for a retry with a higher `max_tokens`. Schema validation remains necessary alongside this check.